**When I scroll back through a Claude Code chat, a faint line appears at the very top showing something I typed earlier. What is that?**

It's a header row that Claude Code's fullscreen rendering, a research-preview display mode, shows while you're scrolled up. The dim text is the most recent of your prompts that has moved above the visible part of the conversation, which tells you which request the output on screen follows.

The row is also clickable. Click it, and the view jumps to that prompt. In iTerm2, mouse reporting is a per-profile setting, so if the mouse wheel does nothing there, turn on Enable mouse reporting under Settings → Profiles → Terminal.